**`"summarized"` as the `display` default on Claude 4.5 and 4.6 models**

`"summarized"` is the `thinking.display` value that fills thinking blocks with summary text. Claude Opus 4.6, Claude Sonnet 4.6, Claude Opus 4.5 and Claude Haiku 4.5 use it when a Claude API request doesn't set `display`. Choosing `"omitted"` removes thinking text from responses, as in these fields for Sonnet 4.6:

```json
{
  "model": "claude-sonnet-4-6",
  "thinking": {"type": "adaptive", "display": "omitted"}
}
```